A student may compute a regression or a probability without error and still have no idea what one odd value will do to the result. That gap lies between doing a formula and having a feel for it, and the feel comes from handling the values. The fitting request on Claude.ai is to describe the gap and ask Claude for an interactive visual to manipulate. The exercise is short enough to fit mid-study, and the student moves on once the idea clicks.